**Letting a desktop app add its network limits to IT's policy**

A network administrator, Ngozi, wants Claude Desktop to pass a gateway's list of permitted outbound destinations (its egress allowlist) to the Claude Code sessions it launches, while her own deployed policy stays on top.

The Claude Code managed setting `parentSettingsBehavior` handles this. She sets it in `managed-settings.json`:

```json
{
  "parentSettingsBehavior": "merge"
}
```

With `"merge"`, Claude Code applies settings supplied by the host process under the admin tier, through a filter that keeps restrictive keys. That suits any host that must pass its own restrictions to the sessions it starts.

The filter lets more than restrictions through, though. Unless Ngozi sets the `allowManaged*Only` locks, the host's permission allow rules and sandbox allowlists pass as well. If she doesn't want the host to contribute those, she needs the locks too.